**Q: My agent on Claude Opus 5.6 kicks off a long test suite, and by the time the results come back the prompt cache has expired. Is there something better suited to this?**

Use the 1-hour prompt cache. It is the pattern Anthropic recommends for Claude Opus 5.6 applications on the Claude API when the prompt cache expires during long commands or tests.

The situation is worth planning for, because Claude Opus 5.6 can spend a long time running tests, builds, and scripts. The condition to watch is the one you describe: the cache expiring while a command is still running. When you see that, switch to the 1-hour cache.